**Q: As a data engineer, I want to know what groundwork sits under Cox Automotive's AI products. How did its data organization change?**

It went from siloed to centralized. Over the decade before Anthropic's case study, Cox Automotive's data teams moved away from siloed operations that focused primarily on vehicle valuations. They shifted to building a centralized, governed data platform, which powers AI applications across all of the company's solutions. Cox Automotive also applies Claude to its enterprise data platform: starting from sparse metadata, its system generates comprehensive descriptions of the datasets so that teams can better understand and use them.